**AI Search & SERP (Automations.app plugin)**

AI Search & SERP is a plugin by Automations.app that is listed on the Claude marketplace. It bundles 12 independent skills. SERP stands for search engine results page, and the skills cover observations of those pages and of AI search answers, along with query panels, citations, brand visibility, locale, volatility, competitor evidence, attribution and structured reporting. Skills included in the plugin are, among others, `ai-answer-evidence-review`, `ai-search-query-panel` and `ai-search-surface-inventory`.